**What needs `@modelcontextprotocol/ext-apps` 1.7.0**

Version 1.7.0 of `@modelcontextprotocol/ext-apps` is the minimum to check for when an MCP App will describe its tools with a schema library such as zod. A developer planning to let Claude act inside the open app, for instance by adding items to a shopping list on screen, should confirm that the installed MCP Apps SDK is 1.7.0 or newer. That version floor applies to `app.registerTool`, the function that registers such app tools in the view's script.